The SKILL.md of `prior-auth-review-skill`, in Anthropic's anthropics/healthcare repository, controls when Claude loads the skill's files. The skill has two subskills, Intake & Assessment and Decision & Notification, each described in its own file. Claude is told to read those files only when they are needed and not to pre-read the whole skill at startup. The instruction is written in capitals:

```
ONLY REVIEW THE SUBSKILL FILES WHEN THEY ARE NEEDED, DONT PRE-READ THE WHOLE SKILL ON BOOTUP
```